Chunking text, text embeddings, BM25 lexical search, reranking results and contextual retrieval are all topics for anyone building a retrieval pipeline around Claude. Claude Academy teaches them together with the full RAG flow, its implementation and a multi-index RAG pipeline. The lessons sit in the course "Claude on Google Cloud", under the module "Retrieval Augmented Generation", the phrase that RAG abbreviates.